**Removing Claude Code installed through npm or WinGet**

To get rid of a copy of Claude Code that was installed as a global npm package, run `npm uninstall -g @anthropic-ai/claude-code`, keeping the `-g` flag because the package is global. For a copy that came from WinGet, the command is `winget uninstall Anthropic.ClaudeCode`. The package is named differently in the two managers: npm uses the scoped name `@anthropic-ai/claude-code`, while WinGet knows it as `Anthropic.ClaudeCode`.